Claude Managed Agents charges come from tokens and from session runtime, two dimensions that are metered separately. Anthropic's listed rates for them have two exceptions. Usage on Amazon Bedrock is billed by AWS, and the listed Managed Agents rates don't apply there. For self-hosted Claude Managed Agents, pricing is obtained by contacting your Anthropic account team.